**Q: We're planning a build on Claude Managed Agents. What are the options for how Claude shows up, and which one did Notion pick?**

A: Teams can implement Claude Managed Agents in three ways: as Claude-branded agents in their product, as an unbranded engine behind their own agent, or as internal agents. Notion went with Claude-branded agents. Product manager Eric Liu tied that choice to Notion's vision of being "the command center for agents," where teams use their favorite agent natively within Notion. For a collaboration product, he said, using an agent inside the product is the core user journey. He named trust as the benefit of bringing in Claude: people trust the intelligence of the model and the experience.